**I put our Bitbucket host in `sandbox.network.deniedDomains`, but `/steward` still printed that it's `about to read` the API. Is the block broken?**

The notice alone doesn't mean it's broken. Adding a GitLab, Bitbucket, or Azure DevOps host's name, with no port, to `sandbox.network.deniedDomains` stops the web API calls that Claude Code makes for its pull request commands, `/ship` and `/steward`. The message that Claude Code is `about to read` the API can still appear afterward, but the call itself isn't made. Keep in mind that the setting doesn't end all contact: git commands that Claude Code runs itself still reach the host. The entry also stops `/ship`'s commit and push.